**Decision guide: where does this text belong in a Claude tool-use conversation?**

A developer using tools with the Claude API often wants to steer what Claude does once a tool has run. A `tool_result` block is the content block that returns a tool's output to Claude, and it is the wrong carrier for that steering. Sort each piece of text with the questions below.

*Did the tool produce it?* Rows from a query, the body of a fetched page and a weather reading are data. They go in the `tool_result`, and they should be all that goes there.

*Did you write it to direct Claude?* A line such as "Summarize these rows in three bullets" is your own instruction. Two places suit it:

- A `user` turn that comes after the `tool_result` block.
- A mid-conversation system message, which is an option only on models that support it.

One case calls for care. If a server tool is still waiting to run (its `server_tool_use` or `mcp_tool_use` block has no result block) and the previous `stop_reason` was `tool_use`, the user message must hold only the `tool_result` blocks. Content after them produces the error `was found without a corresponding ... block`.

*What happens if the instruction stays in the result?* Claude's training leads it to regard commands found within tool output as third-party content that may not be trustworthy. Your sentence arrives through that channel and gets that treatment. The visible signs are that Claude declines to act on the result, or turns to the user and asks whether the embedded directions should be followed. When either sign appears, check first whether your application is placing its own instructions in the `tool_result` content, since that is the likely cause.